**Does the allowed-folders setting really lock anything?**

An accountant who automates her own workflows, Beatriz, lists a single invoices folder in the settings of a third-party local Model Context Protocol (MCP) server. She assumes the server is now unable to open anything else on her computer.

That setting is a configuration-level allowlist, and it is only a cooperative boundary. A well-behaved server respects it. Nothing in the protocol stops a malicious or compromised server from reading whatever its process can reach, so the list works as a guardrail for honest servers.

Enforcement comes from isolation: a sandbox or container where the allowed directory is the only filesystem that exists. Beatriz keeps the allowlist and combines it with a container that mounts just the invoices folder, so the mount she chose is the only filesystem the server can see.